**Q: Where do I find the arguments Claude picked for my tool?**

They are in the `input` property of the tool use block, which is the block in a Claude API response where Claude requests a tool call. In Python, locate the block by type and then read `input`:

```python
tool_use = next(b for b in response.content if b.type == "tool_use")
tool_use.input
```

`tool_use.input` is a dictionary containing the arguments that Claude wants passed to your function. Your application takes those values, runs the function with them, and sends the output back to Claude afterwards.